The sample HTML for the Claude Linked billing button (Claude Platform OAuth, beta) is an anchor with the class `claude-button`, an inline SVG logo, and the button's phrase. With the SVG shortened, it reads:

```html
<a class="claude-button" href="/claude/billing/link">
  <svg ...>...</svg>
  Link your Claude organization
</a>
```

Its markup and logo match those of the Claude sign-in button sample. Only the `href` and the words differ.